Scoping `aws-external-anthropic:*` to a single workspace ARN on Claude Platform on AWS removes the encryption key actions and the account-scoped telemetry destination actions, but two related operations remain available to the IAM role. If it has the ID of a telemetry destination, the role can put its own workspace into that destination or take it out. It can also attach an encryption key to its workspace, provided the key is already registered, and the action that permits this is `UpdateWorkspace`.